# Worked example: a launch status request with Claude Tag

This example follows one task in `#launch-week`, a Slack channel with 19 members. Claude Tag is Claude working in a team's Slack channels, and an organization Owner has already given it its own accounts to the team's tools. Jordan therefore has nothing to set up before asking.

**9:02 AM.** Jordan writes: "@Claude where are we on launch prep? Pull together what's still open from this channel." Claude answers that it will go through the open threads and the launch plan. A simple question would have received a direct reply, but this is a longer task, so a checklist appears.

**9:02 to 9:06 AM.** The thread is quiet while the work happens. The checklist marks off four items: reading 14 open threads, cross-checking the launch plan in Drive, listing who each item is waiting on, and drafting the status summary. None of this runs on Jordan's computer. It runs in an ephemeral cloud sandbox built for the thread. The launch plan arrives through this channel's Drive connection, because a session's reach is set channel by channel.

**9:06 AM.** Sam, who did not start the task, replies in the thread: "fold in the vendor quotes from last week's thread too". He leaves out `@Claude` and does not start over. The running session merges his instruction into the work in progress.

**9:08 AM.** Claude posts the status in the thread: eight items closed and three open, with the venue contract the oldest, waiting on legal since the 2nd. Everyone in the channel can read that result and build on it.